**How long do local session transcripts stay available?**

*We set a custom retention period for conversations and may extend it later. What does that do to transcripts of sessions on people's laptops?*

Those are local session transcripts, meaning sessions on users' machines. In the Claude Compliance API their retention is:

- 6 years by default, controlled by Anthropic.
- Your organization's custom conversation retention period, when a finite one is set.
- 30 days in organizations with HIPAA readiness enabled.

A finite custom period applies even when it is shorter than 6 years. Extending it later doesn't bring back transcripts that have already expired. Export each transcript you must keep past the period before it expires.